A company sells scheduling software to dental practices, and each practice that signs up needs a Claude assistant of its own, built from details typed into an onboarding form. Nobody can write those definitions ahead of time.

The recommended route in Claude Managed Agents is version-controlled files synced with the CLI command `ant apply`. Creating resources in code is the fallback for when they must be provisioned programmatically, and this product fits that case. With the Anthropic Go SDK, the provisioning job calls `client.Beta.Agents.New` for the agent (the persistent object holding model, system prompt and tools) and `client.Beta.Environments.New` for an environment.

Placement still matters. In production the create call belongs in setup, not in the request path. The company runs it once while provisioning a practice and stores `agent.ID`. Each later scheduling request starts a session, a single run, through `client.Beta.Sessions.New` with that stored ID.